**Can someone walk me through what happens, in order, when an MCP server asks the client for generated text?**

That exchange is called sampling in the Model Context Protocol (MCP), and it runs in six steps:

1. The server completes its own work, such as fetching Wikipedia articles.
2. The server creates a prompt asking for text generation.
3. The server sends a sampling request to the client.
4. The client calls Claude with the provided prompt.
5. The client returns the generated text to the server.
6. The server uses the generated text in its response.

The server writes the prompt and consumes the output, while the call to Claude in step 4 is made by the client.